**Plugin marketplace: a short definition**

A plugin marketplace in Claude Enterprise contains plugins and has two defining properties. Its owner is either the organization or, for a personal marketplace, a single member. Its source describes how plugins arrive. With the `manual` source they are uploaded: claude.ai handles uploads, and the Plugins API can also upload when the marketplace belongs to the organization. No two plugins in the same marketplace share a name, so a name such as `sales-toolkit` identifies one plugin within that container.